**Reference card: four Managed Agents session options with a deadline**

Several optional fields of `client.beta.sessions.create()` in Claude Managed Agents have to be settled in the create request. Their rules after creation differ.

| Option | Purpose | Once the session exists |
|---|---|---|
| Memory stores in `resources` | Attached to the container at startup | Not addable through `resources.add()` |
| `vault_ids` | MCP credentials and secrets | Updates that set it are rejected |
| `budget` | Hard dollar cap on spend | Can be changed or removed, never added |
| `async_tools` | Agent works while tools run | Create-only |

**`resources`.** The array accepts files, GitHub repos and memory stores, all attached to the container (the isolated instance where the agent's tools execute) when it starts. Memory stores can be attached only at session creation.

**`vault_ids`.** Each entry is a vault ID of the form `vlt_*`. A vault provides MCP credentials that refresh automatically and `environment_variable` secrets that are substituted at egress.

**`budget`.** The shape is `{type: "limit", max_list_cost: {amount, currency}}`. The amount is counted in cents, so `"500"` means $5 and not $500. This option runs one way: a session born with a cap can have it adjusted or dropped, while a session born without one stays uncapped.

**`async_tools`.** Passing `{type: "enabled"}` allows the agent to keep going and to read messages during its tool calls. Omitting the field leaves the behavior off, and new sessions should set it. Enabling it alters the way the client answers tool calls, so the client needs to be written with that in mind.